**`canceled` and `expired` Message Batch results**

`canceled` and `expired` are two result types in the Claude Message Batches API for requests that were never sent to the model. A `canceled` result means the user canceled the batch before that request could be sent. An `expired` result means the batch reached its 24-hour expiration before the request could be sent. You aren't billed for requests of either type.